**MCP connector in Claude Managed Agents**

The MCP connector is the part of Claude Managed Agents (beta, header `managed-agents-2026-04-01`) that links an agent to Model Context Protocol (MCP) servers. MCP is a standardized protocol, and an agent connected to an MCP server gains access to external tools, data sources, and services. A GitHub assistant agent, for example, can connect to a GitHub MCP server and call the tools that the server exposes, such as `get_issue` or `list_issues`.